A fitness franchise lets every gym location contribute a small extension for Claude, and a nightly job gathers them all into one shared setup. On the night that the count reaches 201, the job fails.

That job uses the Claude Tag API, a beta for Claude Enterprise organizations, to add plugins to a Bundle. A request that adds a plugin may carry no more than 200 distinct IDs in `plugin_ids`. Going over produces status `400` and the code `plugin_limit_exceeded`:

```text
plugin_ids: must hold at most 200 distinct entries when it adds one
```

The limit counts distinct IDs, so removing repeated entries from the list changes nothing when 201 different plugins remain. The developer has to choose which plugins to leave out and send a list of 200 or fewer.